**Decision guide: adapting the Linear × Claude Managed Agents quickstart**

These questions come up when building on `managed-agents/linear` from anthropics/claude-quickstarts, a bridge that lets a Claude Managed Agent, an agent that Anthropic runs, answer in Linear issues.

**Do I need a database to route replies?** No. The bridge is stateless. Routing relies only on the session's `metadata`, specifically `linear_session_id` and `linear_org_id`, so neither a database nor a mapping table exists.

**I want a different model, prompt or tool set. Do I create a new agent?** Edit the agent's file, `agents/linear-assistant.md`, and run the `ant` CLI command with no arguments:

```bash
ant apply
```

A bare `ant apply` reconciles every file that the lockfile tracks and publishes a new version of the same agent.

**Should `claude-lock.json` go into version control?** That lockfile records the IDs of the agent and environment that `ant apply` created. The claude-quickstarts repository ignores it, since each reader creates their own resources. In a project of your own, the README says to commit it.

**Can more than one Linear workspace use the bridge?** By default the first workspace to install owns it. To serve several workspaces, set `LINEAR_ALLOWED_ORG_IDS` in `.env`.

**I have one workspace and want to fix it as the owner. What then?** The same variable pins that choice. To find the ID, check the server's log, where the organization ID appears on install.